On a bottling plant's floor, one assistant links to servers for maintenance, shifts, quality checks and shipping, about sixty tools altogether. The developer wrote a keyword router that guesses which servers to attach for each question, and it needs constant tuning.

Claude Platform has an option for large tool sets. With the MCP connector (beta), which connects the Messages API to remote Model Context Protocol (MCP) servers, a setup with dozens of tools across several servers is a candidate for `defer_loading` together with the Tool search tool. The pair surfaces only the tools relevant to each query. The setting can go in the `default_config` of a server's toolset:

```json
{
  "type": "mcp_toolset",
  "mcp_server_name": "maintenance",
  "default_config": {
    "defer_loading": true
  }
}
```

Each server has its own `mcp_toolset` entry in `tools`, so the plant can defer some servers and leave others as they are.